Tour guides dictate additions to an itinerary assistant from the road, and the developer built a local holding queue that releases each note only when the assistant looks free.

Most of that queue is redundant with Claude Managed Agents. A session accepts events while it is `running` or `idle`, and messages are queued and processed in order. The notes can be sent as `user.message` events when they arrive.

Two states are exceptions. A session waiting on the client (`stop_reason: requires_action`) or paused at its budget (`budget_reached`) accepts only settle events, which resolve work already in progress: `user.tool_confirmation`, `user.tool_result`, `user.custom_tool_result` and `user.interrupt`. The app should hold guides' notes in those two states. With async tools, a session waiting on the client usually accepts a `user.message` too, though that is not guaranteed.